Nadia, a site reliability engineer, has Claude Code working through a long cleanup in auto mode on Amazon Bedrock when her account loses access to the session's model. She knows the account can still invoke other Claude models, so she is surprised that the request fails.

Claude Code normally reacts to a model that Amazon Bedrock rejects as unavailable by switching the session to a different one. Auto mode narrows the choice: Claude Code only switches to a model that auto mode supports on Amazon Bedrock. Account access to a model isn't enough by itself. With no fallback model chain configured, the request fails when none of the models Claude Code tries is available.

To recover from a failure like this, Nadia runs `/model`, highlights a model her account can use, and presses `s` to switch the current session.